**The prompt caching recipe in the Claude Cookbook**

The prompt caching recipe, published in Anthropic's Claude Cookbook at https://platform.claude.com/cookbook/misc-prompt-caching, provides detailed examples and best practices for developers who are getting started with the feature. Prompt caching lets the Claude API resume from a prefix of a prompt instead of processing it again, which reduces processing time and cost for repetitive tasks. On the Messages API, a request opts in with the `cache_control` field, set at the top level or on individual blocks.